**I've built plenty of forms by hand. My understanding is that Automations.app's Form Design & Copy plugin does more than wording and also handles previews and test planning. Is that right?**

Yes. Beyond writing copy, Form Design & Copy lists four design and optimization tasks in the Claude plugin marketplace. It creates responsive HTML previews of forms, designs multi-step form flows, improves mobile accessibility, and plans A/B tests, which compare two versions of a form. Automations.app gives the aim of those tests as getting more qualified leads. Note the exact wording on two of these: the HTML output is described as a form preview, and the A/B testing work is described as planning the tests.